**Maintainers of anthropics/claude-for-financial-advisors enforce the conduct rules, so they can't be penalized under them, correct?**

No, maintainers are not exempt. The Code of Conduct of Anthropic's GitHub repository anthropics/claude-for-financial-advisors lists three possible consequences for participants who violate it: a warning, a temporary ban, or permanent removal from participation in the project. The project maintainers determine which consequence applies. The Code then states that "Maintainers who do not follow or enforce this Code of Conduct may face the same consequences." A maintainer can therefore be warned, temporarily banned or permanently removed for breaking the rules, and also for failing to enforce them.